During code review at a ferry company, a reviewer asks why the Python call that creates lasting notes for the timetable agent has no Managed Agents beta header. The author adds `managed-agents-2026-04-01` "to be safe", and the call immediately starts failing with a 400.

The call targets memory stores, the public-beta feature of Claude Managed Agents that keeps small text documents across sessions. Memory store requests ship under their own header, `agent-memory-2026-07-22`, and a request that carries both headers is rejected with a 400. Removing the added header fixes it. Nothing needs to replace it, because the SDK sets the memory header on every `client.beta.memory_stores.*` call:

```python
store = client.beta.memory_stores.create(
    name="User Preferences",
    description="Per-user preferences and project context.",
)
```

The exception is attaching a store to a session, which is a session call and still uses `managed-agents-2026-04-01`.